**A colleague told me Claude's Equity Research plugin only summarizes earnings. Is that all it's for?**

No, earnings analysis is only one part of what the Equity Research plugin is listed as doing. According to its page in the Claude plugin marketplace, the plugin is used to "Analyze earnings, generate investment ideas, and draft initiating coverage reports using structured equity research workflows." Beyond earnings, then, it covers idea generation and the drafting of initiating coverage reports, and the listing says this work is done through structured equity research workflows. The listing's example of generating ideas is the prompt "Screen for high-conviction investment ideas in the enterprise software sector".